A Zoom Video SDK session that a React Native app cannot join calls for a look at the JSON Web Token (JWT): whether it is correctly formatted, whether it has expired, and whether its claims are valid. Timing also needs checking, since SDK initialization and provider setup should be finished before the join is attempted. Both checks appear under "Session join fails" in the troubleshooting guide of the Zoom plugin's video-sdk skill, in the anthropics/knowledge-work-plugins repository.